**Session lifetime decides how the eval is launched**

The question to ask when running `/claude-api hillclimb` headlessly on a Claude-powered app is whether the session stays alive after the eval command is started. An SDK session that stays open does, so it uses `run_in_background: true` on the `Bash` call exactly as an interactive session would. A run that ends after one shot takes its background work down with it, leaving the eval unfinished. That second case is the `-p` run, where the eval belongs in the foreground.